Eight files shipped with the Zoom Windows Meeting SDK must not be signed by an app's developer: the executables `CptControl.exe`, `CptHost.exe`, `CptInstall.exe`, `CptService.exe` and `aomhost64.exe`, and the libraries `CptShare.dll`, `zzhost.dll` and `zzplugin.dll`. The deployment guide in the Zoom plugin for Claude calls them protected files. Re-signing them is what the guide names as the cause of Error 105035, and not signing them is its remedy.